# Code review: container exclusions in Claude Code sandbox settings

**Context.** A team on Linux uses Claude Code with Bash sandboxing, which runs Claude's shell commands with limits on writes and network hosts. `docker` commands fail in the sandbox, and rootless Podman stops with `cannot clone: Operation not permitted`. The author proposed this change:

```json
{
  "sandbox": {
    "excludedCommands": ["docker *", "podman *"]
  }
}
```

**Comment 1: the mechanism is right.** The `sandbox.excludedCommands` list is the fix for failing `docker` commands and for that Podman error.

**Comment 2: the patterns are too wide.** Anything matching an excluded pattern can run unsandboxed, with the developer's own access to files and hosts. The team only needs Compose and image builds, so list those alone:

```json
{
  "sandbox": {
    "excludedCommands": ["docker compose *", "podman build *"]
  }
}
```

**Comment 3: tell Claude to drop `cd` from the `docker` commands.** A `cd` can keep the command sandboxed, so Claude should leave it out.

**Comment 4: don't assume this covers related failures.** Rootless Podman fails because it creates user namespaces, and on Linux and WSL2 other programs that do so, such as Chromium, can fail too. `No usable sandbox!`, `cannot clone: Operation not permitted`, and `unshare: unshare failed: Operation not permitted` each have a separate fix.

**Comment 5: on `sandbox.allowNestedUserNamespaces`.** The author asked about this setting. It is the one to look at for `unshare: unshare failed: Operation not permitted`, which the team hasn't seen. Because the setting can let code escape the sandbox, it shouldn't be part of this change.